**How far the `read:analytics` scope reaches**

In a Claude Enterprise organization, the credential called an Analytics API key is not a separate kind of object. It is an Enterprise Admin API key, created in claude.ai, to which the `read:analytics` scope has been given. A scope determines which endpoints the key may call. Issuing such a key is reserved for the organization's primary owner, who is also the only person able to turn on the Analytics API.

Two APIs accept a key with this scope. The first is the Claude Enterprise Analytics API, which reports engagement, adoption and cost data across Claude products. The second is the Usage and Cost Analytics API, which reports token usage and cost. The scope does not extend to Admin API endpoints such as those for members and invites; an Enterprise Admin API key needs other scopes for those.

The double reach matters most for cost reporting. Under `/v1/organizations/analytics/`, the Claude Enterprise Analytics API has four cost and usage report endpoints with legacy status:

- `usage_report`
- `cost_report`
- `user_usage_report`
- `user_cost_report`

All four remain supported, so an integration that calls them keeps working. New integrations should be built on the Usage and Cost Analytics API, and existing ones can be migrated to it. A team making that move already holds a key type that the destination API accepts, namely its `read:analytics` key.

Legacy status stops at those four names. The other endpoints of the Claude Enterprise Analytics API, such as the ones for user activity and activity summaries, are not legacy.